Dependencies can be waiting in the sandbox before an agent in Claude Managed Agents (beta) starts using it. A data job needing three Python libraries and one Node.js library declares them in the cloud environment's `config` through the `packages` field, written here as a Python dictionary entry:

```python
"packages": {
    "pip": ["pandas", "numpy", "scikit-learn"],
    "npm": ["express"],
},
```

One condition comes with it: when the environment's networking is `limited`, `networking` must also contain `"allow_package_managers": True`. Without that setting, the API answers with a 400 error.